**Q: Our backend team is split across a few languages, and a colleague told me you need Python to use Claude. Is that true, and do we even have to install a library?**

Python is not required, and neither is a library. A server can contact the Anthropic API in one of two ways: through an official SDK (a software development kit, which is a library for a given programming language) or with plain HTTP requests. Anthropic provides SDKs for Python, TypeScript, JavaScript, Go, and Ruby, so a team working in any of those can use an official SDK. Plain HTTP requests are the other route and need no SDK. Whichever you choose, make the calls from your server rather than from client-side code, so that the secret API key stays protected.